**Q: I'm reviewing the Entra consent screen for Claude's Microsoft 365 connector. What are offline_access, openid and the other basic scopes for?**

During authentication, the connector requests five basic access permissions:

- `User.Read`: sign in and read the user profile
- `openid`: sign in with an organizational account
- `offline_access`: maintain access to data
- `email`: view the email address
- `profile`: view basic profile information

Reading mail, calendars, Teams content, and files is covered by other permissions that the connector requests separately. All of them are delegated permissions, so Claude acts on behalf of the signed-in user and accesses only data that person can already view in Microsoft 365.